# How to propose a change to the Model Context Protocol

A change to the Model Context Protocol (MCP) itself goes through a Specification Enhancement Proposal (SEP). Every SEP needs a sponsor, either a working group or the Core Maintainers. If your change is only a bug fix or a clarification, skip this process, because those need no SEP.

**Step 1: Compare the idea with the roadmap.** See whether it fits the current focus. Review is expedited for SEPs that fall inside the roadmap's priority areas.

**Step 2: Take it to a working group.** Find the group that covers the area and raise the idea in its Discord channel or at one of its meetings. Keep track of where that conversation happened, since the SEP pull request must link to it. When the area belongs to an interest group instead, that interest group can start a working group through the forming-a-group process, and the new working group becomes the sponsor.

**Step 3: Write a SEP that the group wants to sponsor.** Do this after the group has reached consensus. Until a group agrees to sponsor the proposal, keep work in progress in a draft pull request. Add a prototype that satisfies the Prototype Requirements, and consider whether the idea's shape allows it to ship as an extension.

**Step 4: Go to the Core Maintainers.** At this stage you should belong to the working group and be able to open pull requests on the specification repository (github.com/modelcontextprotocol/modelcontextprotocol). If you don't yet have that access, the working group's leads open the pull request. The sponsor is the one who brings the SEP before the Core Maintainers for review.